**Can I check in code whether a model handles PDFs or images before I send one?**

Yes, read the model's `capabilities` object from the Claude Models API (`GET /v1/models`). It maps each capability name to support details containing a `supported` boolean, and keys for all known capabilities are always present, so test the boolean and not the key's existence. The object itself may be null. `pdf_input` covers PDF content blocks and `image_input` covers image content blocks. Similar entries are `batch` for the Batch API, `citations` for citation generation, and `structured_outputs` for structured output, JSON mode and strict tool schemas. An entry looks like this:

```json
"citations": {
  "supported": true
}
```